**When are tool changes sent in the Ruby tool runner?**

*If I call `add_tools` and `remove_tools` several times in one `each_message` block, does each call fire its own request? Where do the changes land in the conversation?*

They are batched. In the Anthropic Ruby SDK's beta tool runner, with `betas: ["inline-tools-2026-09-15"]` passed, the `#add_tools` and `#remove_tools` changes you make while handling a message go out together as one `role: :system` message. It comes right after that turn's tool results and keeps the order in which you made the changes. Changes made before the first request follow the initial messages.

A paused turn (`pause_turn`) delays them: the runner sends that turn back as it came, and the changes go out with the request after that.